How does Anthropic come to hold a record that an organization handles no protected health information (PHI)? It depends on what you see while accepting terms. A PHI question in the Verification Portal means its prompts do the job; no question means you ask your Anthropic account team. The record rules out HIPAA readiness for the organization and is a prerequisite for the Enterprise Frontier Safeguards (EFS) beta on Claude Platform on AWS. A company with a Business Associate Agreement (BAA) and Legacy Zero Data Retention (ZDR) skips this for its current organization and uses a new one.